Priya inherited a shell script that cancels outstanding invitations to her startup's Anthropic organization and logs each result. Reading the output, she sees the same identifier printed under two different names and cannot tell which one the log should keep.

The script calls Delete Invite, the Claude API's beta organization endpoint at `DELETE /v1/organizations/invites/{invite_id}` that deletes a pending invite. Its response holds both `id` and `invite_id`:

```json
{
  "id": "invite_015gWxCN9Hfg2QhZwTK7Mdeu",
  "invite_id": "invite_015gWxCN9Hfg2QhZwTK7Mdeu",
  "type": "invite_deleted"
}
```

The field to use is `invite_id`. The `id` field is deprecated, and `invite_id` is its replacement. Switching changes nothing in the logged data, because `id` always has the same value as `invite_id`. Priya edits the script so that it reads `invite_id` and ignores `id`.